**`effort` versus `max_tokens`: a steering wheel and a wall**

Two Claude API parameters affect how many tokens go to thinking, the reasoning Claude produces before or alongside its reply. They are easy to confuse, and they do different jobs.

| | `effort` | `max_tokens` |
| --- | --- | --- |
| What it does | Guides how deep the thinking goes | Caps the total output of one request |
| What it covers | Lower settings reduce overall thinking and token usage | Thinking and response text, added together |
| Guarantees a number? | No | Yes, as an upper bound |
| Visible signal | No token count is promised | The response stops with `stop_reason: "max_tokens"` at the cap |

Because thinking and the visible answer draw on the same `max_tokens` allowance, a value sized only for the answer can run out early. Size it for both parts.

Use `effort` when the goal is less thinking on typical requests. On some models it is the first tool to reach for:

- **Claude Fable 5.2:** With adaptive thinking (`thinking: {type: "adaptive"}`, where Claude chooses when and how much to reason), this model and Claude Mythos 5.2 think ahead of nearly every reply at `high` effort and above. On Claude Fable 5.2, drop the effort level rather than writing a prompt against deliberation. In Anthropic's testing, an instruction to answer directly failed to stop it from thinking at `medium` effort and above.
- **Claude Sonnet 5.6:** Begin with `low` effort. Only when that leaves too much thinking should you add the prompt that Anthropic tested on this model.

Use `max_tokens` when the requirement is a hard ceiling on thinking cost. Lowering `effort` makes long reasoning less likely, but only `max_tokens` sets a limit that a request cannot pass.